`end_turn` during a running async call describes a Claude Messages API response with no tool call in it. Async tools let an application answer a slow call with `status: "running"` and deliver the outcome later, and Claude can finish its turn in the meantime, for example to answer the user. The response then has a `stop_reason` of `end_turn`, and even the `wait` call is absent. That leaves the application nothing to answer. Its next job is to wait until a running call has a late result and send it in a `user` message.